**Questions and answers on setting up and configuring the TRES Finance plugin**

*What is the plugin, and what license does it use?*
It is the TRES Finance plugin for Claude Code, built for blockchain accounting workflows, ledger management and transaction analysis. Its license is MIT.

*Which command installs it?*
In the Claude Code plugin system, run:

```bash
/plugin marketplace add tres-finance/tres-finance-plugin
```

*Is there a way to load a local copy while developing?*
Yes. Start Claude Code with the plugin directory:

```bash
claude --plugin-dir ./tres-finance-plugin
```

*Can TRES configuration be changed from Claude Code?*
The `tres-settings-management` skill both views and modifies two groups of settings, Organization Settings and Platform Settings, using the TRES MCP GraphQL API.

*What kinds of settings does that include?*
Feature flags, balance diff, commit strategy, cost basis strategy, ERP, pricing and sync boundaries are all covered, along with other config. The skill can also enable or disable platforms.

*Why would a bulk transaction CSV be rejected for missing required columns?*
The header row is the place to look. TRES bulk uploads of manual transactions and sub-transactions use exact display-name columns. `Organizational Wallet` is correct, for example, and `wallet_address` is not.

*Which skill helps with that error?*
Use `tres-upload-tx-header-validation`. It documents those display names and the column order, and it validates or fixes the header row.